MagicSchool's spiral review tool uses Claude to generate math problems that Anthropic's case study describes as pedagogically sound and intellectually stimulating. MagicSchool is an AI copilot for K-12 educators and students. Its founder, Adeel Khan, said, "Claude is almost always accurate for K-12 math, and creates the types of problems teachers actually want to use with students." The claim is Khan's, and the case study does not tie it to a named Claude model version.